While redrawing the account screen of a wine-cellar tracking app, a contractor placed the AI provider's mark after the label, tinted it burgundy and nudged it close to the text. The developer needs figures to send back.

The control is the Claude button from Claude Platform OAuth, a prerelease Beta Service that can change. Its logo comes before the words. The logo's color is `#D97757` on the light button, on the dark button and in `claude-logo.svg`, the logo file for buttons built without HTML. At the default 14-pixel font size, on a page whose root font size is 16 pixels, the logo measures 20 by 20 pixels and sits 10 pixels from the words. The button's CSS states these values:

```css
.claude-button { gap: calc(10em / 14); }
.claude-button svg { width: calc(20em / 14); height: calc(20em / 14); }
.claude-button path { fill: #D97757; stroke: none; }
```